**How to recover an interrupted Messages API stream on Claude 4.6 and later**

A streamed response from the Claude Messages API can break off partway because of a network issue, a timeout or another error. On Claude 4.6 and later models, recovery follows three steps, known as capture-and-resume: keep everything that arrived before the error, send a new request asking the model to carry on, and stream the remainder.

The new request carries the partial output in a user message, next to an instruction to continue. This Python SDK example uses a tiny token list to hold what was received:

```python
client = anthropic.Anthropic()
question = {"role": "user", "content": "Write a detailed analysis..."}
received = []

try:
    with client.messages.stream(
        model="claude-opus-5-6",
        max_tokens=1024,
        messages=[question],
    ) as stream:
        for text in stream.text_stream:
            received.append(text)
except Exception:
    previous_response = "".join(received)
    follow_up = {
        "role": "user",
        "content": f"Your previous response was interrupted and ended with {previous_response}. Continue from where you left off.",
    }
    with client.messages.stream(
        model="claude-opus-5-6",
        max_tokens=1024,
        messages=[question, follow_up],
    ) as stream:
        for text in stream.text_stream:
            print(text, end="", flush=True)
```

The follow-up fills in Anthropic's sample prompt: "Your previous response was interrupted and ended with [previous_response]. Continue from where you left off."

Only text is collected here. A message may hold `text`, `tool_use` and `thinking` blocks, and the last two cannot be partly recovered, so the resume point is the latest text block. The hand-built list and the broad `except` keep the example short; for real code, the recommended practice is to lean on the SDK's own message accumulation and error handling.